**I logged in with `ant auth login`. How do I get Claude Code to use that profile?**

*I've ended up with a couple of Anthropic profiles on this laptop and want to choose which one Claude Code authenticates with.*

Set the environment variable `ANTHROPIC_PROFILE` to the name of the Anthropic profile that Claude Code should authenticate with. That can be a profile created by `ant auth login`, or one created by signing in to a Console account without an API key.

```bash
export ANTHROPIC_PROFILE="<profile-name>"
claude
```

In Windows PowerShell, the assignment is `$env:ANTHROPIC_PROFILE = "<profile-name>"`. The value is the profile's name, not a path. Profiles live in the Anthropic configuration directory, and a separate variable, `ANTHROPIC_CONFIG_DIR`, overrides the path of that directory.